Consider a TypeScript job that drafts release notes and records an OpenTelemetry span for that step. If the job calls Claude through the Anthropic SDK while the span is active, the trace reads from the outside in: the job's span first, the SDK span below it, and the Claude API span below that. The placement of the call inside the job's span is what connects API spans to the application's own traces. A callback passed to `tracer.startActiveSpan` is the place to make that call.